**How the Endor Labs Agent Kit setup skill stays current**

The setup skill of the Endor Labs Agent Kit, a Claude Code plugin that installs and configures endorctl (the Endor Labs CLI), fetches current scan options from the Endor Labs documentation. The plugin's marketplace listing gives the reason as ensuring that users always have the latest flags and capabilities available. Special handling is also included for two situations: multi-tenant environments and non-interactive sessions.